A plan for a Zoom integration should conclude with the smallest thing that can be delivered and still prove the architecture. That closing instruction comes after the steps on user flow, Zoom surface, auth, phases, and risks. It is given to Claude as the last workflow step of plan-zoom-integration, one of the skills in the partner-built Zoom plugin in Anthropic's knowledge-work-plugins repository on GitHub.